`server.registerPrompt` adds a prompt, a message template that a user invokes by name, to a Model Context Protocol (MCP) server built on the TypeScript SDK v2. It takes a name, a config with `title`, `description` and an `argsSchema` defined by `z.object`, and an async handler returning a `messages` array. An argument wrapped in `completable()` can be autocompleted by clients while the user types.

```typescript
const TEAMS = ["engineering", "marketing", "sales"];

server.registerPrompt(
  "example_team_report",
  {
    title: "Team report",
    description: "Summarize who is on a team",
    argsSchema: z.object({
      team: completable(z.string().describe("Team name"), value => TEAMS.filter(team => team.startsWith(value)))
    })
  },
  async ({ team }) => ({
    messages: [
      {
        role: "user",
        content: { type: "text", text: `Use example_search_users to find everyone on the ${team} team, then summarize the team in a short table.` }
      }
    ]
  })
);
```